**Still asked for approval at Always allow on a Team plan**

Sanjay is the Owner of his agency's Claude Team plan. An account manager reports what looks like a bug: she set a Google Calendar tool to **Always allow**, yet Claude asked before moving a client call.

This can happen on his plan. **Always allow** is a tool permission on the Google Calendar connector that lets Claude use a tool without asking, and **Auto** is a permission mode in which Claude can change the calendar without asking first. On Team and Enterprise plans, however, Claude can still ask before it makes a change, even at **Always allow** or in **Auto**. An Owner or Primary Owner on those plans can also limit the approval choices for the connector. When Claude asks, the account manager reads the request and selects **Allow once** to approve that change.